**How long can the `fallbacks` chain be? Can a model appear twice?**

*Claude API server-side fallback: I'd like five entries, with one model repeated for a second try.*

Neither is allowed. In the server-side fallback beta (`server-side-fallback-2026-07-01`), the `fallbacks` list of models to try after a refusal takes three entries at most. A longer list gets a 400 `invalid_request_error`:

```text
fallbacks: List should have at most 3 items after validation, not {count}
```

Each entry must also resolve to a different model. When two resolve to the same one, the 400 reads:

```text
`fallbacks[{index}].model` '{entry}' duplicates an earlier entry in the fallback chain.
```

Trim the list to three or fewer and delete one of any duplicate pair.